**Capabilities outside the MCP core**

Some functionality sits beyond the core Model Context Protocol (MCP): a self-contained feature like authentication, logic that only one industry needs, or an idea still being tested as a candidate for the core. These correspond to modular, specialized and experimental functionality. Each can be specified as an optional addition to the specification, which implementations are not required to adopt. SEP-2133, the now-Final proposal created on 2025-01-21, gave such an addition the name extension; changes made to MCP after finalization are not reflected in that document.